Helen runs IT for a university lab that has split its Claude Console organization into several Workspaces, one per research group. Every time a group gets a new Workspace, she adds a note to her checklist to grant herself administrative rights there.

That checklist item isn't needed if Helen is an organization Admin. In the Claude Console, permissions exist at two levels: organization roles and Workspace roles. Organization Admins automatically receive Workspace Admin permissions in all Workspaces, so no separate grant is required for each one. The automatic grant belongs to the Admin role at the organization level. A colleague with a narrower organization role, such as User, starts from that baseline and gains Admin permissions in specific Workspaces only by being granted them there.